Pointing `ANTHROPIC_PROFILE` at a profile that can't be found is now an error in TypeScript code for the Claude API. Version 0 of `@anthropic-ai/sdk` skipped such a profile. In version 1, a client that was passed no credential throws an `AnthropicError` when it makes its first request. The same error comes from `loadConfig()` called without an argument, a function that follows the client's credential lookup order.